The agent for a dental-lab order tracker finishes a fix, reports that its branch is on GitHub, and stops there. The developer then opens the review request by hand in a browser, which defeats the point of automating the work.

In Claude Managed Agents, opening a pull request takes two separate pieces. The first is a `github_repository` session resource, which clones the repo into the session container and gives the agent filesystem and git access only. The second is access to the GitHub MCP server, which supplies the `create_pull_request` tool. This developer has the first piece alone, and a mounted repository cannot generate pull requests by itself.

The fix is to declare the GitHub MCP server in the agent's `mcp_servers`, add an `mcp_toolset` entry for it to `tools`, and pass a vault holding the GitHub MCP OAuth credential through `vault_ids` when creating the session.